An analyst at a logistics firm is automating work on a map page. At one stage the pointer has to travel to a particular spot on the map, and nothing there should be clicked.

The Claude beta Messages API's browser toolset has an action for exactly this, `mouse_move`. It moves the pointer to a viewport coordinate without clicking. A viewport coordinate is a point in the browser viewport given in pixels, in the same frame as a full-viewport screenshot. The input type is `BetaBrowserMouseMoveInput`, and the request comes as a `tool_use` block whose `name` is `"mouse_move"` and whose `toolset_name` is `"browser"`.

The toolset also has `hover`, which moves the cursor without clicking to either a coordinate or an element. `mouse_move` is described for coordinates, which suits a spot on a map that the analyst identifies by pixel position.